**Cutting off one member completely in Claude for Government**

When a single member must lose access to everything at once in Claude for Government, the correct action is to deactivate the member's account. Switching products off is not a substitute, because that affects applications rather than accounts and does not form a security boundary. The controls with this limit are the three product switches on the admin portal's **Config** page, named **Claude Desktop**, **Claude Code**, and **Claude for Microsoft 365**.